**Runners that stop right after a secret rotation**

Revoking the old secret of a Claude Code self-hosted environment (in public beta on Team and Enterprise plans) ends the runner processes that were launched with it. Their next authenticated request for work is rejected, and they shut down. To bring one back, let your orchestrator restart it, or start it yourself with the new secret in the secret file:

```bash
claude self-hosted-runner --environment-secret-file '/etc/claude/environment-secret' --base-dir '<writable-dir>' --lock-to-account '<your-email>'
```

Keep `<writable-dir>` dedicated to the runner, which can overwrite or delete files in its clones. In the log, this shutdown shows as `poll auth failed`.